Whose storage is it talking about? A developer at a furniture retailer's design-assistant team wonders this after **Test setup** in the Claude Console fails one check, with a message beginning "Another organization's External Storage".

He is connecting an Amazon S3 bucket as customer-owned storage under Enterprise Frontier Safeguards (beta). An External Storage is Anthropic's record of a bucket, as opposed to the bucket itself. The check fails in either of two cases:

* Part of this setup has been used by another Anthropic organization.
* The bucket name is already in use in a different AWS account.

The other organization need not still exist, since storage destinations of a deleted organization can also be counted. So he should ask colleagues about earlier Anthropic organizations, deleted ones included, and whether another AWS account holds a bucket of that name.